**Product manager here. Where in our app should the entry point for Claude Linked billing live, and do we need design time for it?**

Put it where your customers manage billing or integrations. The entry point is the "Link your Claude organization" button, and clicking it is how a customer begins the approval. Its HTML, colors, and logo are ready to copy, so you don't have to design it from scratch.

Budget engineering time for what sits behind it. On each click, your back end creates a `state` value and a PKCE code verifier, sends a pushed authorization request to `auth.claude.com`, and redirects the browser to the approval page. Linked billing is part of the Claude Platform OAuth beta and might not be suitable for production use.